`IMeetingService` is the Zoom Meeting SDK for Windows interface that supplies the two controllers used in screen share capture. Its `GetMeetingShareController()` method returns an `IMeetingShareController`, which offers `GetViewableSharingUserList()`. Its `GetMeetingRecordingController()` method returns an `IMeetingRecordingController`, which offers `StartRawRecording()`. The partner-built Zoom plugin's example, in Anthropic's knowledge-work-plugins repository, fetches both from an `IMeetingService*` named `meetingService`:

```cpp
g_shareController = meetingService->GetMeetingShareController();
g_recordController = meetingService->GetMeetingRecordingController();
```